`abofles-approver` is the Approve agent in the Abo Fles plugin from the Claude marketplace, labelled side Approve, Fable workflow. The listing calls it the final check before the receipt, which is the tokens-and-dollars account that ends each task. It compares the plan against the diff and against the Verify and reviewer replies. The agent is read-only and returns PASS or FAIL with evidence.